**Q: Phone users can watch a shared screen in a Zoom web SDK meeting but can't share their own, if I remember correctly. Is that the case, and what else is missing?**

A: You remember correctly. With the Zoom Meeting SDK for Web, iOS and Android browsers can receive a screen share but cannot send one. The browser-support reference in the Zoom plugin for Claude (anthropics/knowledge-work-plugins) lists five mobile limitations in total: no screen share sending, no virtual backgrounds, no whiteboard editing, no Stay Awake feature and no remote control. Viewing a whiteboard does work on both platforms according to the feature matrix; only editing is unavailable.